The owner of a chain of fitness studios has agreed to sell and asks his banker whether all the possible acquirers get a phone call on the same day.

They do not under the buyer-list skill in the Investment Banking plugin of Anthropic's anthropics/financial-services repository, which ranks the list into three tiers and ties each tier to a point in the outreach. Tier 1 holds 5-10 buyers with the highest strategic fit, proven acquirers with a clear rationale, and they are contacted first. Tier 2 holds 10-15 buyers whose fit is good but less obvious, and they are contacted in a second wave. Tier 3 holds 10-20 buyers that are possible but lower probability, and they are contacted if the process needs broadening. This tiering is Step 4 of the skill's workflow, named Prioritization.